**Headers and credentials for `https://api.anthropic.com/v1/messages`**

`https://api.anthropic.com/v1/messages` is the Claude Messages API endpoint, and a cURL structured outputs request (one carrying a JSON schema for the reply) can authenticate to it in three ways. The headers below use the access token from a CLI sign-in. A workload such as a CI job uses a Workload Identity Federation token instead, and a Developer API key can be sent in place of the token.

```bash
-H "content-type: application/json" \
-H "Authorization: Bearer $(ant auth print-credentials --access-token)" \
-H "anthropic-version: 2026-10-21"
```